To create an Ultipa instance from Claude, the tool is `create_instance`, and `rename_instance` and `delete_instance` handle renaming and deletion. Pausing, resuming and restarting correspond to `pause_instance`, `resume_instance` and `restart_instance`. Version upgrades use `upgrade_version`, while `wait_for_instance_status` waits on an instance's status. All eight belong to Ultipa, the Model Context Protocol (MCP) server listed in the Claude marketplace.